A freelance developer, Omar, has four tickets due and works through them one at a time in a single Claude Code window. He also tends to start building before the approach is settled, then backtracks.

Claude Code has a toolset for each problem. For parallel work, the key tools are `claude --worktree`, the `/batch` command and the `isolation: worktree` option. The Claude Code team calls running 3–5 sessions in parallel, each in its own git worktree, the biggest productivity unlock, and worktree support is native to Claude Code. Omar can start there from the CLI:

```
claude --worktree
```

For planning before building, an area that spans plan mode, model choice and effort levels, the key tools are Shift+Tab, `/effort max` and `claude --name`. Running `/help` shows Omar what is actually available in his session.